A recent job change or promotion, a funding announcement or other company news, hiring for a specific role, and buyer intent can all serve as signals for choosing prospects. Claude users can prospect on these signals through RocketReach, a connector in the Claude marketplace. How deep the buyer intent data goes is not fixed: the listing notes that "intent depth depends on your plan."